An aquarium's volunteer coder finds a forgotten project that logs water-test readings by looking at the screen and typing into a desktop form. Its configuration names Claude Sonnet 4, and she wants the smallest change that gets it running on an Anthropic-operated platform.

The project uses `computer_20250124`, a beta version of the computer use tool that needs the `computer-use-2025-01-24` header on every request. That version is for five models: Claude Haiku 4.5, Claude Sonnet 4.5, Claude Sonnet 4, Claude Opus 4.1 and Claude Opus 4.

Four of them are retired on Anthropic-operated platforms, including her Claude Sonnet 4. Claude Haiku 4.5 is the only one that is not, so pointing the project at it keeps the tool version unchanged. Moving to a model that accepts `computer_toolset_20260801` but not this version requires upgrading the integration first.